Working on a recipe assistant built with Claude, an engineer writes a script that converts his eval runs into input for the hillclimb eval report renderer. Out of habit he names fields like `bestVariant`, and he wonders whether he needs a separate index field to record the order of his lists.

The file he is producing, `state.json`, follows hillclimb state schema v2, which is identified by a top-level field:

```json
{ "schema": "hillclimb/v2" }
```

That snippet shows only the identifier; a full file also needs the required `metrics`, `variants` and `examples` arrays. The dialect is JSON and field names are `snake_case`, so his field is `best_variant` (inside `summary`). Arrays preserve order, so position alone carries the sequence. He can list the baseline first in `variants` with no extra index.